An infrastructure engineer runs the LLM gateway that her company's Claude Code traffic passes through. One question typed by a developer shows up in her logs as a string of separate requests. She has been stitching them together by timestamp, which fails when several people work at once.

Claude Code can label those requests for her. Version 2.1.283 (September 25, 2026) added `x-claude-code-prompt-id` to the gateway hint headers, so an LLM gateway can group the requests that serve one user prompt. The header is opt-in. It is turned on with an environment variable where Claude Code runs:

```bash
export CLAUDE_CODE_GATEWAY_HINT_HEADERS=1
```

With the variable set, she groups requests at the gateway by the value of `x-claude-code-prompt-id` and drops her timestamp matching.